**The next scheduled run will start unless you block it**

Interrupting a scheduled agent's session on Claude Managed Agents (beta) with `user.interrupt` leaves the schedule in place, so another run can begin at its usual time. To hold back scheduled runs while manual ones remain possible, pause the deployment too. To finish the schedule for good, archive the deployment instead. Neither step replaces the interrupt, because a session in progress carries on through both.